"Not eligible" is the HIPAA status that Claude Platform assigns to OpenTelemetry API tracing, the feature in which the Claude API sends spans for model requests and tool use to your observability platform. The status doesn't block export entirely, because HIPAA organizations can export metadata. It is separate from the feature's zero data retention status, which is eligible, with restrictions for Covered Models.